Cases where Claude and human graders differed turned out to teach a feedback team the most. Looking at them, the team found real ambiguity in its rubric for some and, for a few, reason to question the original human grade. The exercise served as a baseline for automated grading and as "an audit of our own consistency." Confidence to continue came from divergences that were "explainable and instructive, not random." That account is from Nayid Orozco, describing Prosper Global's 20-case grading test for its Community Accountability Reporting Mechanism, CARM.